**The `org:admin` scope in CMEK setup**

`org:admin` is the scope that an access token must carry to set up a customer-managed encryption key (CMEK) with the Admin API on Claude Platform. The requirement covers all three calls: creating the external key, validating it, and attaching it to a workspace. The token goes in the `ANTHROPIC_AUTH_TOKEN` environment variable, with `ANTHROPIC_API_KEY` unset, since the SDK and the `ant` CLI send the API key when both variables are set.